**Extensions seen in older MCP handshakes**

An `initialize` request or response on Model Context Protocol (MCP) version `2025-11-25` or earlier may well list extensions in its capabilities. This was existing practice among many SDKs, clients and servers before extensions had official standing in the protocol. The release that made them official was protocol version `2026-07-28`.